**Claude knows the open file right after VS Code starts**

Mei, a technical writer, launches VS Code with yesterday's draft still open and types "tighten the intro" to Claude Code. She used to click inside the document first so that Claude would know which file she meant, and she wonders whether the habit is still needed.

It is not on current versions. Claude Code 2.1.334 (December 1, 2026) changed the VS Code extension so that the open file's path goes with the next message right after VS Code starts or reloads, not only after a click in the file.

Her colleague Paul often has unrelated files open and finds the attached path distracting. The `claudeCode.attachOpenFile` setting turns the behavior off, so he can use that setting to stop it.